**How to contact Anthropic Support from the Claude for Government admin portal**

These steps are for Claude for Government Desktop Org Admins and Tenant Admins. Those are the only two roles with access to the prioritized support path for Claude for Government, so confirm that you hold one of them before you begin.

1. Open the Claude for Government admin portal.
2. Go to the bottom of the portal and click "Support". This opens a help center article.
3. Find the messenger icon in the lower right corner of that article.
4. Click "Send us a message". This click initiates the support process.

Two different labels are involved, and they do different jobs. "Support", at the bottom of the admin portal, only brings up the help center article. "Send us a message" is what begins the request. An admin who clicks "Support" and stops at the article has not yet started the support process.

**Check what you are about to type.** The Claude Help Center page about getting support for Claude for Government is hosted outside Claude for Government's FedRAMP boundary. Do not share sensitive information with Anthropic's AI support bot. If you have drafted a description of your problem ahead of time, read through it and remove any sensitive information before giving it to the bot.